Mei manages a small team building a museum's visitor chat. She would like to compare answers from two different Claude models, and she asks her developer where the app decides which one writes the reply.

On AWS Bedrock (Amazon Bedrock), that decision is made in the request. The museum's server calls AWS Bedrock through the Bedrock client, the component it uses for those calls, and each request includes the visitor's message and a model ID. The model ID selects the model, for example Claude Haiku or Claude Sonnet, and the chosen model processes the request and generates the text.

For the comparison, the developer can send a question such as "Who painted the ceiling in the east hall?" once with the model ID for Claude Haiku and once with the model ID for Claude Sonnet. Mei then reads the two generated responses side by side.